**When is it safe to throw away old messages after compaction on the Claude API? I currently drop them as soon as the call returns 200.**

Wait until you've confirmed that a summary exists. Compaction makes a call that writes a summary of the conversation, and safeguards apply to that call. A refusal is also a 200, so the status alone proves nothing.

When the summary is declined, `stop_reason` is `refusal` and there is no summary. With threshold compaction, the response has a `compaction` block whose `content` is `null`. No fallback runs for a declined summary, so another model won't supply one.

In that case keep the original messages. Make the deletion conditional on `stop_reason` not being `refusal` and on a summary being present.